**Q: Hi, beginner here! I pictured Claude's thinking as a separate scratchpad, so I only budget space for my prompt and the answer. Is that right?**

Not quite. Thinking, the reasoning Claude does before it answers, counts against the model's context window, so leave room for it when you plan long conversations.

The thinking text in the response is a poor measure of its size. Depending on the `display` setting, you see a summary or nothing, while output tokens count the full thinking. The Claude API reports the share that went to thinking in this response field:

```text
usage.output_tokens_details.thinking_tokens
```

Log that value on real requests to learn how much thinking your workload uses. The model matters too, because Claude models differ in which earlier thinking blocks they keep in a conversation.